Kwame leads infrastructure at a logistics firm and reviews each integration that his engineers request. Someone wants Claude connected to the firm's Better Stack data, and Kwame asks whether it reaches beyond graphs and outages into setup and team matters.

It does, judging by the tool names on the marketplace listing of the Better Stack plugin for Claude. Alongside its dashboard, monitor and incident tools, the plugin lists these six:

- `application`
- `applications`
- `create_application`
- `clusters`
- `create_cloud_connection`
- `change_team_member_role`

Three of the names concern applications, one concerns clusters and one concerns a cloud connection. The last, `change_team_member_role`, is named for altering a team member's role, which answers Kwame's question about team matters. He records all six in his review, along with the listing's address, `mcp.betterstack.com`.